# Architecture decision record: desktop regression agent on Claude Sonnet 4.6

**Context.** We need an agent that clicks through our desktop installer after each build. The chosen model is Claude Sonnet 4.6, which supports computer use only through the `computer_20251124` tool version, and that version requires a beta header. Two decisions were open: where the agent runs, and which `effort` setting it uses.

**Decision 1: prototype on the reference implementation, then build our own.** The `computer-use-demo` project in the `anthropics/claude-quickstarts` GitHub repository is meant for getting started and contains every component needed for Claude to use a computer. Replacing it means supplying four things ourselves:

1. a virtualized or containerized environment suited to computer use,
2. code that implements the tool's actions,
3. an agent loop that calls the Claude API and executes the `tool_use` results with that code,
4. an API or UI that takes user input and starts the loop.

**Decision 2: `effort` defaults to `medium`.** Anthropic's internal benchmarking of the `computer_20251124` tool suggests `medium` for Claude Sonnet 4.6 and Claude Opus 4.6, where it gives the best ratio of accuracy to cost.

**Alternatives considered.**

- *`max`:* rejected. On Sonnet 4.6 and Opus 4.6 it adds token cost and does not improve accuracy on UI tasks.
- *Thinking disabled, to save money:* rejected. On these two models `low` consumes fewer output tokens than turning thinking off, since fewer mistakes lead to fewer retries.
- *`low`:* adopted for the nightly bulk run, which is our cost-sensitive loop.

**Consequences.** A change of model reopens Decision 2. With the same tool version, Claude Opus 4.7 has a suggested default of `high`, with `low` for high-throughput or cost-sensitive workloads.